**A finance export built on reports now marked legacy**

Oren, a finance analyst who writes his own scripts, exports Claude usage and costs every month and then regroups the rows in a spreadsheet. His script was written against the older reports, and he now also has to break figures down by parent organization.

Version 1.2.0 of the Anthropic TypeScript SDK (2026-10-23) added usage and cost reports by dimension and marked the older reports as legacy, so the newer reports are the ones to build on. Version 1.7.0 (2026-11-09) added parent organization filtering and grouping to the usage and cost reports, which covers his new breakdown. Oren upgrades to 1.7.0 and moves his export to the reports by dimension.

A colleague working on a chat feature benefits from the same upgrade, since version 1.2.0 also added support for message threads.